While tidying firewall rules for a shift-rota agent that runs on Amazon, Azure and Google clusters, an administrator needs to know which resolvers its pods must never reach. For self-hosted Claude Managed Agents on Kubernetes in `closed` or `gateway` `egress.mode`, a sandbox pod tests these addresses on TCP port 53 at startup and doesn't start if it can connect:

| DNS server | Addresses |
| --- | --- |
| Amazon VPC's DNS | `169.254.169.253`, `fd00:ec2::253` |
| Azure's DNS | `168.63.129.16` |
| LocalDNS on Azure Kubernetes Service (AKS) | `169.254.10.10`, `169.254.10.11` |
| Google Cloud's DNS | `169.254.169.254` |
| NodeLocal DNSCache | `169.254.20.10` |

If one of your network policies or host firewall rules opens any of them, exclude sandboxes from it. In `closed` mode only, the cluster DNS servers in the pod's `/etc/resolv.conf` are tested on port 53 too.